Clear Street Studio is a connector listed in the Claude marketplace. It links Claude to a user's Clear Street accounts so that questions about a portfolio and its activity can be asked in plain language. The subjects it covers include holdings, positions, orders, trades and profit and loss (P&L), among others. The listing presents these conversational questions as an alternative to pulling reports.